The setup sequence for a whole-application user profile in Enterprise Frontier Safeguards (EFS) on Claude Platform has four stages:

1. Set up your organization if that isn't done, and use the Claude Console for its workspace step.
2. Get one user profile approved for the whole application.
3. Send the profile's ID on every request, in the `anthropic-user-profile-id` header.
4. Verify with test requests after the approval and before real traffic, looking for new objects in your bucket.